**Why Inspector tabs differ from one MCP connection to another**

When the tabs differ between two Model Context Protocol (MCP) connections in `@modelcontextprotocol/inspector`, one cause to consider is whether each connection uses legacy or modern (2026-07-28) operation. No tab stays the same across that divide; all of them change. The MCP Inspector calls legacy and modern its two protocol eras, and it settles which one applies through protocol-era negotiation, which behaves identically in its web, CLI, and terminal UI clients.